More passes and cheaper attempts arrived together in one upgrade that Anthropic measured on a Claude Managed Agents task set, using a single run for each model. The share of attempts passed went from 62% to 93%, token cost per attempt went from $0.041 USD to about $0.010 USD, and each passed attempt cost about 84% less. The older model was Claude Haiku 4.5 as served, and the newer one was Claude Haiku 5.5 at `medium` effort.